A freelance integrator, Tomás, is setting up an HTTP client for a customer's Zoom account tooling. He needs two addresses: the machine-readable description of the account endpoints, and the root that every request path attaches to.

Both appear in `references/accounts.md`, the Accounts reference in the rest-api skill of the Zoom plugin, a partner-built Claude plugin in the anthropics/knowledge-work-plugins repository. It names the canonical OpenAPI JSON for the Zoom Accounts API and the base URL:

```
OpenAPI JSON: https://developers.zoom.us/api-hub/accounts/methods/endpoints.json
Base URL:     https://api.zoom.us/v2
```

The reference itself mirrors that OpenAPI document, so the JSON is the original description. Tomás sets the base URL once and appends listed paths to it; `/metrics/chat`, for example, becomes `https://api.zoom.us/v2/metrics/chat`.